**Q: If I build a plugin in Claude, is it stuck in the place where I made it? I do most of my real work in Claude Code.**

It isn't stuck there. A plugin is a group of files that teaches Claude how to do a specific job, and plugins work across Claude. The skills inside one, meaning the knowledge and workflows that shape how Claude works, are available in three places: conversations, tasks, and Claude Code.

Suppose your plugin has a skill that holds your team's review methodology. You can use it in a conversation, use it in a task, and have it in Claude Code too. Plugins require a paid plan: Pro, Max, Ultra, Team, or Enterprise.